**Q: Top-level fields in the Compliance API org settings response?**

A call to `GET /v1/compliance/organizations/{organization_id}/settings` in the Claude Compliance API returns a `SettingRetrieveResponse` object with four fields:

- `type`: optional, with the default value `"effective_organization_settings"`.
- `api_keys`: an array of objects describing the Compliance API keys configured for the organization hierarchy.
- `organization_id`: a string.
- `settings`: an array whose items can be of many types, including Boolean, Integer and String.

Because the items in `settings` are not all the same type, code that reads the array has to handle more than one item type.